**Q: My understanding is that I can only message a Claude Code cloud session from the laptop that launched it, since that machine has the session state. Is that right?**

No, any machine works as long as you're logged in there with `claude auth login`. This is the command for sending a follow-up to a running Claude Code cloud session:

```bash
claude -p "your message" --cloud <session-id>
```

The CLI authenticates with your Anthropic account credentials and sends no local session state, so nothing ties the command to the computer that started the session. Where the session executes doesn't matter either: it can be on Anthropic-managed infrastructure or on your organization's self-hosted environment. Note that `--cloud` itself requires a claude.ai account.